**Q: If I send a patch to Anthropic's PHP SDK, is my code going out under MIT? I remember seeing an MIT license there.**

A new contribution is not under MIT. By contributing to the anthropics/anthropic-sdk-php repository, you agree that your contributions are licensed under the Apache License, Version 2.0, as its CONTRIBUTING.md states. The license text is in the repository's `LICENSE` file.

Your memory has a basis, however. The README of the Anthropic SDK for PHP says that versions released before the change from the MIT License, and third-party contributions merged before it, remain under the MIT License, which is kept in `LICENSE-MIT`. A patch that you submit now falls under Apache 2.0.